After a merger, a telecom analyst inherits hundreds of numbers to set up, hand out and retire across the company's Zoom Phone account, plus one number to attach to a text message campaign. Doing it by hand would take days, so she plans a script and looks for the right permission.

The Zoom plugin's reference of classic OAuth scopes, in anthropics/knowledge-work-plugins, puts account-wide number management under `phone:write:admin`. Its list includes "Create phone numbers", "Activate phone numbers", "Assign phone numbers", "Update a phone number" and "Delete a phone number". It also has "Add BYOC phone numbers", along with "Add peering phone numbers", "Update peering phone numbers" and "Remove peering phone numbers". For the campaign there is "Assign a phone number to SMS campaign". Her script requests `phone:write:admin`, the scope described as "View and manage all users' phone information".